**Q: Our agent narrates every step in several paragraphs. It's nice to read in the logs, but how expensive is that habit on the Claude API?**

You pay for it in two ways. First, output tokens cost five times as much as input tokens on Claude Haiku 5.5, Claude Sonnet 5.5, Claude Opus 5.5, Claude Fable 5.2, and Claude Fable 5.1, so generated prose is the pricier kind of token to begin with. Second, in an agent loop every token the model writes comes back as input on every later turn. Paragraphs written early in a run are therefore paid for again and again until the run ends. Ask for shorter answers in the prompt; lowering `max_tokens` does not have that effect, because the model cannot see the cap.